**Fetching the next page of projects**

To continue past the first batch of projects in Anthropic's Compliance API, reuse the token that the previous response handed back, exactly as received. Its contents should never be decoded or interpreted, since the format can change with no notice. On `GET /v1/compliance/apps/projects` the token arrives in `next_page` (a string or null), beside `data` and the `has_more` flag for remaining records, and it goes back in the `page` query parameter.

```json
{
  "has_more": true,
  "next_page": "page_eyJjcmVhdGVkX2F0IjoiMjAyNS0wNi0wMVQxMDowMDowMFoiLCJ1dWlkIjoiYWJjMTIzIn0="
}
```